# Exercise: one call, three workspaces

Dana has a personal Developer API key scoped to the organization. A personal key acts as its owner, with the owner's roles. She has set `ANTHROPIC_API_KEY`, so the Claude Python SDK picks up the key without an argument, and she names the workspace on the call:

```python
client = Anthropic()

message = client.messages.create(
    model="claude-opus-5-6",
    max_tokens=1024,
    messages=[{"role": "user", "content": "Hello, Claude"}],
    extra_headers={"anthropic-workspace-id": "wrkspc_01AbCdEfGhJkLmNpQrStUvWx"},
)
```

Predict the Claude API's response when she swaps in the ID of each workspace below.

1. A workspace where her role is Workspace Billing.
2. A workspace where her role is Workspace User.
3. A workspace that exists but that she has no access to.

Then answer this: what key would let her delete the `extra_headers` line?

**Answers**

1. A 403 `permission_error`, with a message such as "The account linked to this API key does not have permission for this endpoint." Workspace Billing can't send Messages requests.
2. The same 403. Workspace User can't send Messages requests either. In both cases Dana holds a role in the workspace, but the role doesn't allow this request.
3. A 404 `not_found_error` reading "Workspace `<uuid>` not found." For an organization-scoped key, this error can mean that the owner can't access the workspace, even though it exists. The message gives the workspace's UUID instead of the `wrkspc_` ID.

A key scoped to one workspace makes `extra_headers` unnecessary, because its requests can omit `anthropic-workspace-id`. That key works only in its own workspace.